Synchronized multi-room listening on a Sonos system depends on grouping rooms, and a user can group or ungroup them from a conversation with Claude. Music playing in one room can also be moved to another. The tools `add_players_to_group`, `remove_players_from_group` and `move_audio_to_players` correspond to these tasks, and all three appear in the tool list of the Sonos plugin in the Claude marketplace.